An in-house lawyer wants a first AI policy that covers scope, permitted uses and data handling, and he wonders what each part will look like when it comes back. With the policy-starter skill of the ai-governance-legal plugin (in Anthropic's claude-for-legal repository), he first picks sections from a checklist in a scope interview. Claude then drafts only those sections, in the checklist's order. Each has the same parts:

- a header and scope sentence;
- substantive rules adapted from the cited model policies;
- inline source attribution where a rule is adapted from a specific source;
- open questions at the bottom.

An attributed rule looks like this: "Attorneys must verify the accuracy of all AI-generated work product before using it in representation of a client `[ABA Formal Op. 512]`."